What an MCP tool's description claims has to be exactly what the tool does, stated narrowly and without ambiguity, and each operation should be kept focused and atomic. Four annotations should accompany a tool: `readOnlyHint` (it does not modify its environment), `destructiveHint` (it may perform destructive updates), `idempotentHint` (repeated calls with the same arguments have no additional effect) and `openWorldHint` (it interacts with external entities). Clients should not base security-critical decisions on them alone. These rules are from the mcp-builder skill's MCP server best practices reference in Anthropic's anthropics/skills repository.